A custom Claude Code theme starts from the `dark` preset unless its JSON file in `~/.claude/themes/` says otherwise. To begin from a different built-in preset, you can choose `light`, `dark-daltonized`, `light-daltonized`, `dark-ansi`, or `light-ansi`, and you can also state `dark` explicitly. The field that takes this value is `base`, shown here selecting `dark-ansi`:

```json
{
  "base": "dark-ansi",
  "overrides": {
    "success": "#50fa7b"
  }
}
```